"Submit All Reviews" is what a user clicks to finish a review in the eval viewer of Anthropic's skill-creator skill, part of the claude-plugins-official repository. Clicking it saves all of the user's feedback to `feedback.json`. Before that point, the user navigates the viewer in either of two ways: with the prev/next buttons or with the arrow keys.